**Change scans in the `/claude-security` menu**

The `/claude-security` menu of the Claude Security plugin for Claude Code offers a scan of only your branch's diff whenever the branch has commits that its base lacks. This kind of run, a change scan, lets you check a branch before you merge it, and it requires Git. Prepare by committing the edits you want scanned, then stash everything else from your shell:

```bash
git stash -u
```

The alternative is a full scan of the codebase, which reads the working tree.